**`message.usage.input_tokens` and `message.usage.output_tokens` in a tool runner loop**

`message.usage.input_tokens` and `message.usage.output_tokens` give the input and output token counts for a single Claude message. Each message yielded by the Anthropic Python SDK's beta tool runner (created with `client.beta.messages.tool_runner`) carries these fields, so they describe one turn of the tool-use loop. The Claude Cookbook compaction tutorial from November 24, 2025 reads both on every iteration and adds them to running totals.

```python
total_input = 0
total_output = 0

for message in runner:
    total_input += message.usage.input_tokens
    total_output += message.usage.output_tokens
```